**Our git marketplace stopped syncing, though the installed plugins are still there. It looks like the host's certificate authority is distrusted. What are my options?**

This can happen where Claude Desktop on 3P gives git a filtered copy of a certificate file, one with distrusted authorities removed. It does so when the system-level configuration names a file in `http.sslCAInfo`, and for the default file of Apple's git on macOS. If the host's certificate leads only to a removed authority, syncing can stop, while installed plugins stay.

You have two fixes. Give the host a certificate from a different authority, or keep the current certificate and set `http.<url>.sslCAInfo` in git's system-level configuration to a certificate file that lists the authority.